**`inspection-to-capa` when no prior history exists**

The `inspection-to-capa` skill in Anthropic's Claude for Manufacturing plugin searches history for the same problem at step 3, automatically, when the nonconformance report is written. If no prior history exists, the skill tells Claude to say so. It gives the reason in one sentence: "Absence of recurrence is not evidence of a one-off."